**What's the status option in Claude Duet for Mac, and can other people see it?**

"Show your status in the menu bar," in Settings > General, displays a short status such as "In a call" only in your own menu bar. It's off by default, and you must first turn on "Show Claude Duet in the menu bar."

To produce the status, the app checks:

- When you last typed, clicked, or scrolled
- The app in front
- Other apps' microphone use and calls
- Screen mirroring, screen lock, sleep, the screen saver, and user switching
- Connected displays, power, and time zone